**Keeping a cached command list current in a TypeScript Agent SDK app**

The commands available in a Claude Code session are not fixed at startup. For instance, the agent may move into a subdirectory where Claude Code finds skills. An app on the Claude Agent SDK that stores the list should overwrite its copy whenever a `"system"` message with the subtype `"commands_changed"` arrives, because the `commands` field (`SlashCommand[]`) contains the entire new list. That message is typed `SDKCommandsChangedMessage`.

```typescript
if (message.type === "system" && message.subtype === "commands_changed") {
  cachedCommands = message.commands; // replace the whole list
}
```